Organization settings > Artifacts is where an Owner turns on artifacts in a Claude Enterprise organization that has Zero Data Retention (ZDR) for Claude Code. Anthropic's Claude changelog states that artifacts stay off for such an organization until an Owner makes that change, so the feature does not appear in chat or in Claude Cowork on desktop by default.